Before switching an existing Claude Messages API integration to no-thinking responses, a developer should look for two thinking-related features that can't be combined with that mode. Each one causes a 400 error once `thinking.type` is set to the model's off value, for example `"disabled"` on Claude Opus 5. The first is thinking block clearing. The second belongs to preserved thinking and is its `block_binding` field. A request can have thinking off or use these features, but not both.